**Troubleshooting: files disappear after a paused Skill operation**

*Applies to:* Agent Skills in the Claude Messages API, shown with the Anthropic Python SDK and `claude-opus-5-6`.

**Symptom.** A long job, such as generating and processing a large dataset, returns a `stop_reason` of `pause_turn`. You send another request to continue, and the files that the Skill made earlier in the turn are gone.

**Background.** Skills run through the code execution tool in a container, and some operations need more than one request. `pause_turn` signals that the API paused a long-running Skill operation. Claude continues its turn once you pass the response back as-is in a later request.

**Cause.** The continuation listed the Skills but omitted the container ID. A request without that ID runs in a new container, and files from earlier in the turn are lost.

**Fix.** Read the ID from the paused response. Its `container` object provides `id` along with an `expires_at` timestamp. Send the ID in the same `container` object as the Skills. Below, `response` is the paused response, `messages` is the list you sent, and `client` is `anthropic.Anthropic()`.

```python
messages.append({"role": "assistant", "content": response.content})
response = client.messages.create(
    model="claude-opus-5-6",
    max_tokens=4096,
    container={
        "id": response.container.id,
        "skills": [
            {
                "type": "custom",
                "skill_id": "skill_01AbCdEfGhIjKlMnOpQrStUv",
                "version": "latest",
            }
        ],
    },
    messages=messages,
    tools=[{"type": "code_execution_20250825", "name": "code_execution"}],
)
```

**Check afterwards.** Look at `stop_reason` on the new response too. If it is `pause_turn` again, repeat the step inside a loop with a limit such as `max_retries = 10`, and leave the loop once `response.stop_reason != "pause_turn"`.